**Oak National Academy in the Claude Marketplace**

Oak National Academy is a publicly funded, independent body sponsored by the UK Department for Education. It provides teaching resources aligned to England's national curriculum, and one way to reach them is through the Oak National Academy connector listed in the Claude marketplace. A connector links Claude to an outside body of content so that the content can be used during a conversation. In this case, the connector brings Oak's free, fully sequenced resources for England's national curriculum into conversations with Claude.

The scale is large. Once Oak is connected, Claude can draw on thousands of sequenced curricula and teaching resources. They span 17 subjects and Key Stages 1 to 4, the phases of the national curriculum that Oak's materials cover.

The listing explains why a curriculum library is useful to an AI model. By Oak's account, its content is written and quality-assured by subject experts, which the listing sums up in the phrase "Made by teachers, for teachers." The stated consequence is that Claude can work from a solid curriculum base rather than generating material from scratch.

That claim comes with a limit, and the listing states it plainly: "Claude can draw on Oak's content, but will not always do this." Connecting Oak makes the resources available to Claude, but it does not guarantee that any particular answer was built on them. A reply about a curriculum topic may rest on Oak's expert-written material, or it may not.